**Which of these two constants has to exceed my tool's runtime?**

```python
MAX_WAIT_SECONDS = 600
MAX_IDLE_SECONDS = 1800
```

The second one. Both come from the Python program in Anthropic's "Build an async tool loop" tutorial for the Claude Messages API, and both values are that program's own choices, so you can change them. `MAX_WAIT_SECONDS` limits a single wait, meaning how long the loop holds Claude's `wait` call unanswered. `MAX_IDLE_SECONDS` limits how long the loop waits for a running call after Claude ends its turn; if nothing finishes in that time, the loop ends. Set this second limit longer than your slowest tool takes. A tool that needs 40 minutes, for example, outlasts the tutorial's 30.